A coding agent on the Claude API works through long sequences of steps in production, but its eval consists of isolated one-shot questions. Problems that emerge only across many steps cannot show up in those scores. The opposite pairing, a long agentic eval for a single-turn product, has its own blind spot. An evident mismatch of this kind belongs at the start of the report, and Claude Platform's eval health checklist calls the property being compared interaction shape.